**Q: We run a bootstrap endpoint that hands configuration to the Claude add-ins for Office. What should it return so that telemetry goes to our collector?**

Include the OpenTelemetry collector keys in the JSON body that your bootstrap endpoint returns. This applies to direct-provider Claude for M365 deployments (Excel, PowerPoint, Word, Outlook) that authenticate against Amazon Bedrock, Google Cloud Vertex AI, Microsoft Foundry, or a gateway.

```json
{
  "otlp_endpoint": "https://otel-collector.example.com",
  "otlp_headers": "Authorization=Bearer <token>"
}
```

`otlp_endpoint` is the collector's HTTPS base URL, without `/v1/traces`, since the add-in appends that path. `otlp_headers` is optional and carries authentication headers as `key1=value1,key2=value2` pairs. A value in the bootstrap response overrides the same parameter in the manifest URL.